# Who Decides What: Adaptive Thinking and Effort in the Claude Java SDK

Two settings in a Claude API request divide a decision between the model and the developer.

**Claude's share** is adaptive thinking. In this mode Claude judges dynamically whether a request calls for reasoning and how much. It is the recommended mode for Claude 4.6+ models, and Java code targeting Fable / Mythos 5/5.1/5.2, Opus 4.6+ or Sonnet 4.6+ should prefer `ThinkingConfigAdaptive` to a fixed `budgetTokens` figure.

**The developer's share** is effort, chosen from five constants on `OutputConfig.Effort`: `LOW`, `MEDIUM`, `HIGH`, `XHIGH` and `MAX`.

Used together on one builder, the two give control over the balance between cost and quality. A helper can expose only the part that the developer owns:

```java
import com.anthropic.models.messages.MessageCreateParams;
import com.anthropic.models.messages.OutputConfig;
import com.anthropic.models.messages.ThinkingConfigAdaptive;

static MessageCreateParams request(String prompt, OutputConfig.Effort effort) {
    return MessageCreateParams.builder()
        .model("claude-opus-5-6")
        .maxTokens(16000L)
        .thinking(ThinkingConfigAdaptive.builder().build())
        .outputConfig(OutputConfig.builder().effort(effort).build())
        .addUserMessage(prompt)
        .build();
}
```

A caller rewriting a product blurb might pass `OutputConfig.Effort.LOW`, and one reviewing a concurrency design might pass `OutputConfig.Effort.XHIGH`. The request shape is identical in both cases.

Passing the level as a required argument has a further effect: no call falls back on a model default. Those defaults differ, with Claude Opus 5 at `high` and Claude Opus 5.5, Opus 5.6 and Sonnet 5.6 at `medium`.